Reusing a Claude API request with one value changed doesn't require rebuilding it from scratch in Java, and it doesn't disturb the original. Given an already built `MessageCreateParams` named `params`, the Anthropic Java SDK produces the variant in one statement:

```java
MessageCreateParams modified = params.toBuilder().maxTokens(2048L).build();
```

The earlier object retains every value it had, because editing a builder has no effect on instances built before the edit. The call that starts this copy is `toBuilder()`.